Legacy ZDR appears in the data handling rules of Claude Managed Agents (beta) as part of one exception. Managed Agents is not eligible for zero data retention (ZDR), except for self-hosted Managed Agents under Legacy ZDR. That exception is stated for ZDR. HIPAA is a separate item with its own status, "not eligible," which applies to all Managed Agents sub-features.